**I'm moving the Claude Cookbook's LlamaIndex sub-question example out of a notebook. Is the `nest_asyncio` bit mandatory everywhere?**

It isn't. The Claude Cookbook SubQuestionQueryEngine recipe (March 1, 2024) marks these Python lines as necessary only inside a Jupyter notebook:

```python
import nest_asyncio
nest_asyncio.apply()
```

Jupyter keeps an event loop running in the background. When the notebook starts another event loop to make async queries, the loops end up nested, and nesting is normally not allowed. `nest_asyncio` permits it for convenience. Outside Jupyter, you can leave those two lines out.